`cma-trusted-ca` is the ConfigMap name to use when a Kubernetes install of self-hosted Claude Managed Agents must trust a private certificate authority and the server values file doesn't yet set `server.trustedCA.configMapName`. Set that value to `cma-trusted-ca`, and create the ConfigMap from the authority's certificate, saved as `ca.pem`:

```bash
kubectl -n cma-server create configmap cma-trusted-ca --from-file=ca.pem
```

If the value is set already, add the certificate to the `ca.pem` of the ConfigMap that it names instead.